**How Claude members see their own usage and spend**

A member nearing their own usage or spend limit can be shown a ring in the message box of chat and Cowork, indicating how much of the limit is used up; the mobile apps are not covered by that setting. Members can also be given a view of their own spend broken down by product, model, and skill. Admins control these as "Usage ring in the message box" and "Member analytics". Through the Claude Compliance API call `GET /v1/compliance/organizations/{organization_id}/settings`, they are `member_usage_ring_enabled` and `member_usage_dashboard_visible`.